**Q:** My video helper pointer is null in a Zoom Video SDK app on Windows. I fetch it at startup, one line before initializing the SDK. I suspect the order matters. Does it?

**A:** It does. Helpers, the objects that control your own streams, must be obtained after `sdk->initialize(params)`. Called before initialization, a getter such as `sdk->getVideoHelper()` returns `nullptr`. The singleton hierarchy guide in the Zoom plugin of Anthropic's knowledge-work-plugins repository shows both orders:

```cpp
// WRONG - SDK not initialized
IZoomVideoSDKVideoHelper* helper = sdk->getVideoHelper();  // nullptr!
sdk->initialize(params);

// CORRECT
sdk->initialize(params);
IZoomVideoSDKVideoHelper* helper = sdk->getVideoHelper();  // Valid
```

Swapping your two lines so that `initialize` runs first matches the correct version.